**cURL call to `us.anthropic.claude-opus-5-6` on Amazon Bedrock**

The URL `https://bedrock-runtime.us-west-2.amazonaws.com/model/us.anthropic.claude-opus-5-6/invoke` invokes a Claude model through Amazon Bedrock's US regional endpoint (CRIS). The cURL command adds `--aws-sigv4 "aws:amz:us-west-2:bedrock"`, passes the AWS access key ID and secret access key with `-u`, and sends two headers: `x-amz-security-token` carrying the session token, and `content-type: application/json`.

```bash
curl https://bedrock-runtime.us-west-2.amazonaws.com/model/us.anthropic.claude-opus-5-6/invoke \
  --aws-sigv4 "aws:amz:us-west-2:bedrock" \
  -u "$AWS_ACCESS_KEY_ID:$AWS_SECRET_ACCESS_KEY" \
  -H "x-amz-security-token: $AWS_SESSION_TOKEN" \
  -H "content-type: application/json" \
  -d '{
    "anthropic_version": "bedrock-2023-05-31",
    "max_tokens": 1024,
    "messages": [{"role": "user", "content": "Hello, world"}]
  }'
```